**Q: I pasted my whole Foundry endpoint address into `ANTHROPIC_FOUNDRY_RESOURCE`, and Claude Code rejects it as soon as I send a message. Isn't that what belongs there?**

That variable expects only the name of your Microsoft Foundry resource, such as `my-resource`. Claude Code refuses a URL or a host name in `ANTHROPIC_FOUNDRY_RESOURCE`, and the refusal comes when you send a message. In Bash or Zsh, the fix looks like this:

```bash
export ANTHROPIC_FOUNDRY_RESOURCE=my-resource
```

A full address has its own variable, which you can use as the alternative:

```bash
export ANTHROPIC_FOUNDRY_BASE_URL=https://my-resource.services.ai.azure.com/anthropic
```

Substitute your own resource name for `my-resource` in either form.